**Worked Example: Tracing an Expert Quotation with Guidepoint and Claude**

Consider a researcher preparing a memo for a business decision who wants to support it with what experts have said in interviews. The researcher has added Guidepoint, a plugin from the Claude marketplace that is listed as offering real-time access to trusted expert knowledge and is intended to put expert insights directly into research and decision-making workflows. The steps below follow what Guidepoint's listing describes.

**The tool.** The plugin lists exactly one tool:

```
search_library
```

**The material.** According to Guidepoint's listing, the content available to Claude is a set of 100,000+ expert interview transcripts that have been compliance-reviewed.

**What comes back.** When the researcher asks Claude about the topic of the memo, the listing says that what Claude pulls from those transcripts is verbatim excerpts, that is, passages in the exact words of the interview record. The researcher can therefore work with quoted text.

**The check.** Guidepoint states that every source transcript is linked inline so that the data can be verified. Before placing a quotation in the memo, the researcher follows the link that accompanies it and compares the excerpt with the transcript it was taken from.

At the end of these steps the memo contains an expert's words as they appear in a Guidepoint transcript, and the researcher knows which transcript each quotation belongs to.